# Design note: answering Claude Code's tool calls with MCP tasks

**Context.** An MCP server with a slow tool can answer a long-running `tools/call` with a task, using the messages that the MCP tasks extension defines.

**Decide per request.** On a protocol revision 2026-07-28 connection, each request carries Claude Code's client capabilities. This fragment shows a request that can become a task:

```json
{
  "params": {
    "_meta": {
      "io.modelcontextprotocol/clientCapabilities": {
        "extensions": {
          "io.modelcontextprotocol/tasks": {}
        }
      }
    }
  }
}
```

A `tools/call` request that can't become a task omits that extension, so the handler reads it on every call.

**Keep a path that finishes in the response.** If a tool's `tools/list` entry names an MCP App view to all clients, calls from the main conversation of a claude.ai chat leave the extension out as well. For those calls, finish the work and return the tool's output in the `tools/call` response.

**Know what the task answer changes.** Outside cloud sessions and claude.ai chats, Claude Code's tool call time limits, including the wall-clock limit and the idle timeout, apply until the server answers with the task. After that, a background task has no Claude Code time limit by default. If the user makes Claude wait for the result, the limits apply for the whole task, and the status checks that the server answers count as activity for the idle timeout.

**Expect users to look up outcomes through other tools.** In cloud sessions and chats, Claude can report that tracking stopped after failed status checks. The job can still be running, so users ask Claude to check again and, if no result follows, to find the outcome with the server's other tools. When the server no longer knows the task, the result may be lost, and users take the same route before running the job again.